# Timeline of One Turn in the Road Trip Planner

This timeline follows a turn in the road trip planner, a Claude Managed Agents quickstart in `anthropics/claude-quickstarts` that requires `@anthropic-ai/sdk` 1.0.0 or later.

1. **The page loads.** `/api/session` creates or resumes the session behind the browser's cookie and returns its event log. `/api/stream` then proxies the session's SSE (server-sent events) tail.
2. **The user sends a message.** `/api/chat` sends one `user.message` to the session.
3. **Work begins.** `span.model_request_*` events drive the working state and the token stats, and thinking starts drive the activity line.
4. **Text streams in.** The SDK helper `accumulateManagedAgentsEvent` runs in the browser and folds `event_start` / `event_delta` previews into one growing `agent.message` snapshot. A preview is speculative; the buffered event carrying the same id replaces it, and the shared id means nothing jumps on screen.
5. **A draft goes out for review.** On `agent.thread_message_sent`, the activity line reads "waiting on Plan reviewer..." until the reviewer's reply lands.

Three branches can change this sequence:

- **A model request errors.** No buffered event ever follows, so the request's terminal `span.model_request_end` drops the snapshot. `session.error` tells the UI whether a retry is in progress or the turn is dead.
- **The client attached mid-generation.** Deltas for a preview that it never saw open are dropped, and the buffered event delivers the full message.
- **The user presses Stop.** The button POSTs to the fourth route, `/api/interrupt`, which sends `user.interrupt`. The agent winds down, and the `session.status_idle` event that follows returns the UI to ready.